A contractor is building a typed HTTP wrapper in which every request option must be marked as required or optional. She has reached the call that fetches one of her client's Claude environments and needs to know how to declare its headers.

For the Claude API's Get Workspace endpoint, the beta call `GET /v1/organizations/workspaces/{workspace_id}`, two headers are defined and both are optional. `anthropic-version` is a string. `anthropic-beta` is an array of `AnthropicBeta` values. Her wrapper can model the first as an optional string and the second as an optional list.

The example request sets the version header and leaves `anthropic-beta` out, alongside the `Authorization` header that carries the API key:

```bash
curl https://api.anthropic.com/v1/organizations/workspaces/$WORKSPACE_ID \
    -H 'anthropic-version: 2026-10-21' \
    -H "Authorization: Bearer $ANTHROPIC_API_KEY"
```